**A pairing conversation about re-running the tunnel setup component**

Two engineers are rotating the token of an MCP tunnel on Claude Platform (research preview), deployed with Docker Compose and programmatic access. The setup component is the Compose service named `setup`.

**Jonas:** Setup declined to rotate. I changed nothing since install.

**Amara:** That explains it. The binary refuses when the `--token-version` integer is unchanged. Edit `docker-compose.yaml` and turn `--token-version=1` into `--token-version=2`.

**Jonas:** Why not type the flag in the terminal?

**Amara:** The number should persist for future setup runs, so it belongs in the file. Remember also that CLI arguments replace the service's `command`, which holds the `init` arguments, and keep only its `entrypoint`. That is why `docker compose run --rm setup renew-cert --output=dir:/data` executes `/setup renew-cert --output=dir:/data`.

**Jonas:** I saved `ANTHROPIC_IDENTITY_TOKEN` from install day. Can I paste it?

**Amara:** No, that OIDC JWT has expired. Mint another by following the Workload Identity Federation provider guide for our environment, then run this in `mcp-tunnel/`, with our real organization ID:

```bash
export ANTHROPIC_FEDERATION_RULE_ID=fdrl_...
export ANTHROPIC_ORGANIZATION_ID=00000000-0000-0000-0000-000000000000
export ANTHROPIC_IDENTITY_TOKEN=...
docker compose run --rm setup
export TUNNEL_TOKEN=$(sudo cat data/tunnel-token)
docker compose up -d cloudflared
```

**Jonas:** Are any variables conditional?

**Amara:** Two are. `TUNNEL_ID=tnl_...` is exported only if we set it at install, and `ANTHROPIC_WORKSPACE_ID=wrkspc_...` if the federation rule is workspace-scoped.

**Jonas:** Should I revoke an API token afterward?

**Amara:** None exists. Setup authenticates through federation.